**Tracing Claude calls on different platforms**

To trace Claude usage on Amazon Bedrock, Vertex AI or Microsoft Foundry, an application relies on spans that the SDKs emit inside it. These OpenTelemetry SDK spans are a beta there and on the Claude API and Claude Platform on AWS. The latter two platforms alone add a second beta, OpenTelemetry API spans for Managed Agents and the Messages API, set up by adding destinations. The Console handles that on both. The other route is the Admin API or, on Claude Platform on AWS, Amazon's gateway with SigV4 and IAM.